A price alone does not show which kinds of traders hold positions in a market. To reveal who is positioned where, one Claude marketplace plugin sorts Hyperliquid traders by their track record, on a range from smart money and whales to "exit liquidity". That plugin is Coinversa Pulse, and its listing says the grouping comes with tracking of every wallet on Hyperliquid.